**Comparison: Analysis Workflows and Translational Work in the Bio Research Plugin**

The Bio Research plugin for Claude groups several of its capabilities under two headings, deep analysis workflows and translational work. The table sets them side by side.

| | Deep analysis workflows | Translational work |
|---|---|---|
| First capability | Automated quality control on single-cell RNA-seq (RNA sequencing) data | Generating FDA/NIH-compliant clinical trial protocols |
| Second capability | Batch correction and cell type annotation with scvi-tools | Converting lab instrument output files to Allotrope Simple Model format |
| Third capability | Launching nf-core bioinformatics pipelines | Applying a systematic research problem selection framework |
| Named tools or formats | scvi-tools, nf-core | Allotrope Simple Model |

On the analysis side, two of the three capabilities make up the plugin's single-cell workflows: checking data quality automatically, and using scvi-tools to correct for batches and annotate cell types. The nf-core pipelines handle RNA-seq, variant calling and ATAC-seq, and their input can be either local data or public GEO/SRA data.

The translational capabilities are more varied in what they produce. One yields a clinical trial protocol, described in the plugin's Claude marketplace listing as FDA/NIH-compliant. Another yields a converted file, and that conversion covers 40+ instrument types. The third is a method for choosing a research problem systematically.

File conversion falls on the translational side even though it handles lab data. Bio Research places the Allotrope Simple Model conversion alongside protocol generation and problem selection, apart from its scvi-tools and nf-core workflows.